**Worked example: tracking down a failed request with the ngrok plugin**

Suppose that a developer has added the ngrok plugin to Claude from the Claude marketplace and that calls to one of her APIs have begun to fail.

She opens with the question, "Which request failed, and why?" This is one of the example requests in ngrok's listing, which says that a user can ask Claude to see exactly which request failed and why. Among the plugin's tools, two are retrieval tools whose names refer to traffic: `gw_get_traffic_inspector_request` and `gw_get_connection`.

Next she wants to read up on the error. The plugin has three documentation tools for Claude to draw on, named `docs_get_error`, `docs_search` and `docs_get_page`.

Her third question is about her account: "What does my plan include, and what am I using?" The listing states that the plugin can report both of these things.

If she wanted to look at a resource or remove one, the plugin also carries a pair of resource tools, `get_resource` and `delete_resource`.

Later in the week she needs to reach an API that sits inside a customer's network. The same plugin applies, since connecting to devices or APIs in customer networks is another request that ngrok's listing says Claude can be given.